# Decision guide: adding an MCP server to Claude Code from another client's instructions

Model Context Protocol (MCP) servers connect AI tools to outside systems and aren't specific to Claude Code. A server's setup page may be written for Claude Desktop, Cursor, or another client and give no `claude mcp add` command. What the page does give tells you which command to build.

**An `https://` URL.** The server is remote, so add it over HTTP:

```bash
claude mcp add --transport http example https://mcp.example.com/mcp
```

Pass any API key or token header with `--header`. When the instructions say the endpoint uses SSE (Server-Sent Events, a deprecated transport), follow the SSE setup. Claude Code v2.1.265 or later switches from HTTP to SSE when the server doesn't accept HTTP. On earlier versions, pass `--transport sse`.

**A `wss://` URL.** This is a WebSocket server, and `--transport` doesn't accept `ws`. Define it in `.mcp.json` or with `claude mcp add-json`.

**An `npx`, `uvx`, or binary command.** The server runs on your machine as a stdio process:

```bash
claude mcp add <name> --env <KEY>=<value> -- npx -y <MCP_SERVER_PACKAGE>
```

The whole launch command follows `--`, which keeps flags such as `-y` from being read as Claude Code options. Environment variables go in `--env`, after the name and before `--`.

**An `mcpServers` JSON block.** Claude Code reads the same wrapper key and entry shape, but `claude mcp add-json` takes the object inside `mcpServers`, not the wrapper. This block:

```json
{"mcpServers":{"example":{"command":"npx","args":["-y","<MCP_SERVER_PACKAGE>"]}}}
```

becomes:

```bash
claude mcp add-json example '{"command":"npx","args":["-y","<MCP_SERVER_PACKAGE>"]}'
```

An entry with a `url` needs a `type` added first, and a key with characters other than letters, numbers, hyphens, and underscores needs a new name.